A newsroom's editorial-tools team polls the Activity Feed every few minutes. One developer asks what happens during a fault on Anthropic's side: will Access Transparency events arrive missing their log position, or vanish?

Neither happens under the transparency log (beta). Once the organization's log exists, and while the organization is enrolled, each event is appended to the log before `GET /v1/compliance/activities` serves it. If a fault stops the feed from obtaining the index, the feed delays the event instead of sending it without `transparency_log_leaf_index`, the integer giving its position in the log.

The delayed event is already in the log. It shows up on the feed, index included, once the fault is remediated. Her poller therefore needs to accept late-arriving events, and within those conditions it needs no step for patching an index in afterward.